A brand-new incident channel in Slack can begin with a team's oncall context because that context was saved at workspace level rather than in one channel. Of the notes Claude Tag rereads whenever a conversation starts, one set belongs to each channel and one set is shared across the workspace. The shared set is where the claude-tag-oncall plugin's setup skill, `oncall-init`, writes, so all channels draw on it.